# Comparison: `claude plugin init` and `claude plugin install`

Both Claude Code shell commands leave you with a plugin, but they serve different needs: `init` creates a new plugin, while `install` fetches an existing one from a marketplace.

| | `init` (alias `new`) | `install` (alias `i`) |
| :- | :- | :- |
| Argument | A new `<name>` | An existing `<plugin>` |
| Destination | Always `~/.claude/skills/<name>/` | The scope chosen with `--scope` |
| Role of the manifest | Is written, with `<name>` as its `name` | Declares the options you can set |

**Manifest values.** With `init` you author them. `--description` supplies the description, and `--author` and `--author-email` override defaults taken from `git config user.name` and `git config user.email`. With `install` you set options the manifest already declares under `userConfig`, repeating `--config <key=value>` once per option. On v2.1.285 or later, a `<server>.<key>` key reaches the `user_config` of an MCP server bundled as a file inside the plugin.

**Where the plugin comes from.** A scaffolded plugin loads next session as `<name>@skills-dir`, provided an administrator hasn't blocked skills-directory plugins. An installed plugin comes from a marketplace. If that marketplace is new to you, `--marketplace <source>` (v2.1.292 or later) adds it and installs the bare-named plugin in a single step.

**Reaching a team.** Since `init` has no location flag, it writes under your home directory and not into the repository. For a marketplace plugin, install at project scope and commit `.claude/settings.json`:

```bash
claude plugin install formatter@my-marketplace --scope project
```

Every teammate then adds the marketplace and repeats that command in their own clone.